On his laptop, a developer of a podcast show-notes generator signs in with `ant auth login`, yet his C# program behaves as if he had no credentials. His setup code assigns `ApiKey` on the `AnthropicClient` from an environment variable that exists only on the production server. Locally the lookup yields null, and he assumed the client would then fall back to his login.

The Anthropic C# SDK does not fall back in that case. Setting `ApiKey` at all, even to null, stops the client from reading an `ant auth login` profile. To use the profile, he leaves the property untouched:

```csharp
using Anthropic;

AnthropicClient client = new();
```

This default form resolves credentials from `ANTHROPIC_API_KEY`, `ANTHROPIC_AUTH_TOKEN` or the login profile. Code that must inject a key should throw when its variable is unset, so that null is never assigned.